Minutes after a deploy, a hotel group's night-audit bot, which works a front-desk program by screen, stopped completing any task. The deploy had changed the model from Claude Sonnet 5 to `claude-opus-5-6` and nothing else. Every request to the Claude API came back as a 400 error whose message opened with:

```text
'claude-opus-5-6' does not support tool types:
```

The message goes on to name the rejected type. Here the culprit was the bot's older computer use tool, the tool that lets Claude operate a desktop. Claude Opus 5.6 refuses every earlier version, including `computer_20251124` and `computer_20250124`, and accepts the `computer_toolset_20260801` toolset.

Code arriving from Claude Opus 5, Opus 4.8, 4.7, 4.6, 4.5, 4.1 or Claude Sonnet 5 has to make this move. Remove the earlier version's beta header, send `{"type": "computer_toolset_20260801"}` in `tools` without a name or display size, and update the agent loop.